**Kubernetes and Docker Compose compared: preparing for a redeploy that turns into a restore**

Two methods exist for rolling back self-hosted Claude Managed Agents. A redeploy runs the old release on the migrated database, and a restore brings back a database backup. A rollback that begins as the first can finish as the second, and so idle cleanup, which deletes the `/workspace` files of sessions idle past a set time, is switched off for every rollback. Both releases' files get the change, which keeps cleanup off whichever release ends up starting.

| | Kubernetes | Docker Compose |
| --- | --- | --- |
| Setting | `dispatcher.retentionDays` | `CMA_SANDBOX_WORKSPACE_KEEP` |
| Record the current value from | The new sandbox values files | The new `.env` |
| Set `0` in | Each old and new file that sets it | Both `.env` files |
| If a file lacks the setting | Only files that set it are changed | Add the line, because the default limit is 7 days |
| Where `cannot downgrade` appears | The migration job's log | `docker compose logs`, after `docker compose up` fails |

On Compose, the line `CMA_SANDBOX_WORKSPACE_KEEP=0` is safe even on a release that has no idle cleanup. A value in the terminal overrides the `0` in `.env`, so clear it before redeploying:

```bash
unset CMA_SANDBOX_WORKSPACE_KEEP
```

The last table row marks the point where the method changes. A log containing `cannot downgrade` ends the redeploy on either platform, and the next action is to restore the database backup. Kubernetes operators wait for Helm to fail before they move on. Compose operators stop as soon as they find the message in the logs.